A developer at an insurance firm keeps the old claims code in another folder on her machine and wants a fresh workspace to use it where it is. The `modernize-preflight` command of Anthropic's code-modernization plugin accepts `--source <path>`, an absolute or relative directory. The command tells Claude to check that the directory exists and is not the filesystem root or the user's home directory. Only if `legacy/$system` (the plugin's location for the named system's code) does not exist yet does Claude create a link:

```
mkdir -p legacy && ln -s <absolute path> legacy/$system
```

On Windows it is a junction instead:

```
cmd /c mklink /J legacy\$system <absolute path>
```

If `legacy/$system` already exists and points somewhere else, for example because a colleague linked it earlier, Claude is to say so and change nothing.